The rust-analyzer-lsp plugin, a Rust language server for Claude Code published in Anthropic's anthropics/claude-plugins-official repository on GitHub, names one entry under the "Supported Extensions" heading of its README: `.rs`. Files carrying that extension are the ones for which the plugin offers its code intelligence and analysis, and no other extension appears in the list.